A junior developer at an insurance broker passed two IDs to a Claude Tag call in the order they appear in the URL, parent first and child second, and Python rejected the call. The beta methods in the Anthropic Python SDK order them differently. A method that acts on one credential, domain or target of a Claude Tag bundle takes that item's ID as the first argument. The bundle's ID follows as `bundle_id`, which is keyword-only, so it has to be passed by name. `create` and `list` work on the whole collection and instead take `bundle_id` as the first argument. With `client` as the SDK client and `params` as the request parameters:

```python
creds = client.beta.organization.claude_tag.bundles.credentials
creds.retrieve(credential_id, bundle_id=bundle_id)  # one item
creds.create(bundle_id, **params)                   # collection
creds.list(bundle_id)                               # collection
```